`Mcp-Param-Priority` is the header that appears in the priority example of SEP-2243, the Model Context Protocol (MCP) proposal on HTTP header standardization for the Streamable HTTP transport (created 2026-02-04, status Final). A server marks the string parameter `priority` of its `generate_report` tool with `"x-mcp-header": "Priority"`. The client then copies the argument into the header, which lets network infrastructure prioritize certain requests. SEP-2243 records the design as accepted, so later protocol changes appear only in the current MCP specification.

```http
POST /mcp HTTP/1.1
Content-Type: application/json
Mcp-Session-Id: 1f3a4b5c-6d7e-8f9a-0b1c-2d3e4f5a6b7c
Mcp-Method: tools/call
Mcp-Name: generate_report
Mcp-Param-Priority: high

{
  "jsonrpc": "2.0",
  "id": 6,
  "method": "tools/call",
  "params": {
    "name": "generate_report",
    "arguments": {
      "report_type": "quarterly_summary",
      "priority": "high"
    }
  }
}
```